**Where the credentials for an authenticated MCP server go**

Giving an agent tools from your team's issue tracker can involve authentication, because a Model Context Protocol (MCP) server may require credentials. Claude Managed Agents stores such credentials in vaults. When the MCP server uses OAuth and Claude Managed Agents is self-hosted, put the tokens in a vault credential of the `mcp_oauth` kind, which needs encrypted storage, and add the token endpoint's exact hostname to `mcp.allowed_hostnames`. Without that entry, your server can't refresh the access token, and the agent loses access when the token expires.